A CMEK key has a starting point in time. With customer-managed encryption keys (CMEK), Anthropic uses a key from the customer's own AWS KMS, Google Cloud KMS, or Azure Key Vault to encrypt certain data at rest that Claude stores. The key's protection extends only to data written after the key takes effect. Anything that was written earlier is not protected by that key.